`test-generator` is the test-writing agent in `code-quality`, the standard example plugin of plugin-dev's plugin-structure skill in the anthropics/claude-plugins-official repository. Its generation process runs in five steps: code analysis, path identification that maps all execution paths, input design covering all paths, assertion design, and writing tests in the project's framework. According to its agent file, generated tests include happy path scenarios, edge cases and boundary conditions, error handling verification, mock data for external dependencies and clear test descriptions.